An employment lawyer does all her drafting in a word processor and keeps files in shared cloud folders, and she doesn't want to copy text into yet another website. GC AI, a Claude-powered platform for in-house legal teams, has a web interface but also integrates through a Microsoft Word plug-in and Google Drive connectivity. A consistent intelligence layer carries the lawyer's company-specific context, playbooks, and prior work product across every surface, so the same standards apply in Word as on the web. The lawyer remains responsible for the final step: in GC AI's process, lawyers review the output, check the reasoning, and confirm the relevant legal sources before finalizing advice or documents.